An observability vendor ships an agent that digs through log archives to explain outages. The platform team maintains its infrastructure tooling in Go and needs a single binary that picks up each investigation and gives it an isolated container.

Claude Managed Agents supports this through a self-hosted environment, which keeps tool execution on the vendor's machines. The Go SDK's mid-level work poller is built with `environments.NewWorkPoller` and a `WorkPollerOptions` struct. `poller.Next()` advances, `poller.Current()` returns the work item, and `poller.Err()` reports an error.

```go
poller := environments.NewWorkPoller(ctx, client, environments.WorkPollerOptions{
	EnvironmentID:      environmentID,
	EnvironmentKey:     environmentKey,
	BlockMs:            param.Null[int64](),
	ReclaimOlderThanMs: param.NewOpt[int64](2000),
	Drain:              true,
	AutoStop:           param.NewOpt(false),
})
for poller.Next() {
	dispatch(poller.Current()) // own function: skips non-session items, starts a container
}
err := poller.Err()
```

`AutoStop: param.NewOpt(false)` suits a design in which each container makes its own stop call.